"Feel free to keep things light if you like" went into the system prompt of a plumbing-supply lookup bot. Claude Opus 5.6 kept reasoning just as long over simple part numbers.

The bot runs on adaptive thinking, where Claude determines per request whether to think. Prompts that steer it are sensitive to exact words, so a phrasing with no effect should give way to a more direct one:

```text
Thinking adds latency and should only be used when it will meaningfully improve answer quality, typically for problems that require multistep reasoning. When in doubt, respond directly.
```

Asking for less thinking can lower quality on tasks that need it, so harder requests, such as sizing a multi-branch pipe run, deserve a test. Effort levels are calibrated and remain the preferred control. On Claude Fable 5.2, Claude Sonnet 5.5 and Claude Haiku 5.5, a prompt doesn't reliably reduce thinking, and lowering effort is the fix.